**Q: Once `/tabular-review` finishes, how do I know how much checking is left for my team? I'm using the corporate-legal plugin.**

Step 6 of the skill (anthropics/claude-for-legal repository) gives you a one-screen summary after the table is written. It reports the document count, column count and rows completed. It counts the `not_present`, `unclear` and `needs_review` cells in each column, and the skill calls those counts the verification workload. It names any columns where the normalization pass flagged more than 10% of rows and says where the output files are. Finally, it reminds you that every cell is a lead, not a finding, and that verification is required before the table informs a rep, a schedule or a memo.